Shorter prose, more reading during research, and tool calls that can come ahead of any stated plan are changes a developer may notice after leaving Claude Opus 5.5 for Claude Opus 5.6. Schedules need attention too: asked how long a project takes, Claude Opus 5.6 usually estimates as though it were the one doing it. Telling it in the prompt that a human team will carry out the work addresses this. Reviewing prompts for these behaviors is a recommended migration step.